**Filtering the Agent Skills catalog**

Filtering excludes certain skills from the Agent Skills catalog, the list of available skills that an agent shows its model. Three reasons are common: the user disabled the skill in settings, a permission system denies access to it, or the skill opted out of model-driven activation, for example through a `disable-model-invocation` flag. A filtered skill should be hidden from the catalog entirely. Listing it and then blocking it at activation time would let the model waste turns trying to load a skill it can't use.